A PowerShell command in Claude Code may stop at a permission prompt, or be denied, instead of being approved automatically. If a prompt appears and you trust what the command does, approve it; if the command was denied, have Claude write it a different way. These steps apply to PowerShell commands that Claude Code flagged with the message `could not fully check your permission rules`.